Three baseline runs of a grant-writing tool's eval are done, and the developer plans to test cheaper Claude API configurations first and decide afterwards what counts as good enough, probably the old average.

The order should be reversed. In an eval-driven cost-reduction search, the quality floor is pre-registered: written down before round 1, with its rationale stated. One example is the baseline's best repeat. The baseline mean read after the fact is never the floor.

A measured migration shows the reasoning. Its registered floor was set above the baseline mean, because a single-repeat score at or just under that mean is as likely to be below baseline as at it. Such a score is not admissible evidence that the cheaper configuration matches the old one. The developer should record the floor and its reason, then start the candidate runs.